When a developer is iterating on code with Claude Code and plans to look over the changes afterward, an approval prompt before each edit is unnecessary. For this style of work, Claude can read, edit files, and run common file system bash commands with no prompt in between, and the review happens later. The permission mode built for that workflow is Accept edits.